**Three ways of seeing a product problem, as Fullstory compares them**

The Claude marketplace listing for the Fullstory connector sets Fullstory against two familiar kinds of evidence. The comparison is the listing's own argument.

| Kind of evidence | What the listing says it provides |
|---|---|
| Analytics tools | Numbers |
| Error logs | Code exceptions only |
| Fullstory | What users actually experienced, including silent failures |

A silent failure, in this sense, is one that never threw an error, so an error log has no record of it. The listing illustrates the difference with a before and after: "conversion dropped 12%" becomes "the coupon field fails 5x more for logged-out users."

Fullstory does not drop the numbers or the errors. Its listing says Fullstory MCP hands Claude analytics for sizing a problem along with session replay for seeing why it occurred, and describes these as the two halves of product investigation. Console and network errors are among the things Fullstory autocaptures, next to clicks, page views, form inputs and two frustration signals, rage clicks and dead clicks. Because this capture is automatic, the listing says many questions can be answered with no instrumentation.

One of the scheduled tasks that the listing proposes for Claude targets exactly the gap that error logs leave. Named "silent-failure watch," it has Claude check key flows every hour for frustration that has no logged error, and flag anything new.